**Pressing keyboard shortcuts through the Claude API**

A keyboard combination in the Claude API's beta computer toolset is written with plus signs between the modifiers and the key. One modifier gives strings like "ctrl+s" and "alt+Tab", while two give a string like "ctrl+shift+Escape". A single key can be pressed as well. The string goes in the `text` field of `BetaComputerKeyInput`, the input of the action whose `name` is `"key"`.

```json
{ "text": "ctrl+shift+Escape" }
```